**A guide by role to "Unified Claude: Security and admins Q&A session"**

Admins and security teams are the intended audience for Anthropic's on-demand webinar "Unified Claude: Security and admins Q&A session". It advises them on moving their organization to unified Claude, meaning one Claude rather than the separate chat and Cowork experience, ahead of that separate experience's deprecation. The four listed topics can be sorted by the question that a viewer brings.

**An admin asking what changes for governance.** One topic is how unified Claude simplifies the governance experience for admins. It matches Anthropic's stated position that one unified Claude is easier to govern.

**An admin asking what changes for colleagues.** Another topic is why unified Claude makes it easier for end users to use Claude for work. Anthropic's related claim is that a single unified Claude is simpler for the team.

**A security team asking how to assess the change.** The webinar covers how to run a security review for the unified Claude experience. One of the two featured speakers, Abel Ribbink, works in Applied AI, Security, at Anthropic. The other is Amelia Pedone of Customer Success at Anthropic.

**Anyone planning the migration.** The remaining topic pairs the rollout timeline with what an organization can do now to prepare.

The statements about simplicity, ease of use and ease of governance are Anthropic's own position as presented for this webinar.